`"drop_block"`, a setting of `prefix_mismatch_behavior` on the Claude API, covers a gap in conversations where each model already has its own `system` or `tools`. The harness keeps each model's last version, yet the setup fails wherever one model runs the preserved-thinking prefix check on thinking blocks that another model produced. Requests to the checking model therefore send `"drop_block"`. The setting needs `adaptive` thinking. A harness without `adaptive` thinking instead moves all models to one shared `system` and `tools` and deletes all earlier thinking a single time.